**Dividing `row.cost.amount` by a number fails in Python. How do I turn Claude's cost figures into dollars?**

The value is a string, so parse it first. `GET /v1/organizations/analytics/cost`, part of the beta Usage and Cost Analytics API, returns `amount` and `list_amount` as decimal strings that count cents, with six decimal places. Convert each one and divide by 100:

```python
from decimal import Decimal

Decimal("41280.000000") / 100  # $412.80
Decimal("51600.000000") / 100  # $516.00
```

With rows from the Anthropic Python SDK, the same step is `Decimal(row.cost.amount) / 100`. Skipping the division overstates spend a hundredfold. You don't need any currency handling, since the `currency` field is `"USD"` on every row.